**From CAD variants to a design decision in Claude for Manufacturing**

Claude for Manufacturing, an Anthropic plugin published as a reference implementation that is not actively maintained, has two design skills that work in sequence. One produces candidate designs and the other compares them.

The first is `design-space-explore`. It takes the model the user already has open in Autodesk Fusion and applies changed parameters to it, generating a batch of CAD variants directly in Fusion. According to the plugin's README, it never designs from scratch and never touches the base model. Its first step is to test whether the quantity to be varied actually drives the geometry, and if it does not, the skill stops before generating anything. It then shows how many variants the request would produce and waits for a yes, because a live CAD connection makes 3,000 variants as easily as 30. Every variant is written out in the shape the second skill reads, including those that failed to regenerate.

The second skill, `trade-study-report`, starts from a filled-in matrix and whatever analysis exists, and turns them into a ranked, cited comparison. A cell nobody filled in does not receive an invented score. An option that fails a hard requirement is disqualified outright instead of being marked down.

A sensitivity analysis, which tests how the ranking depends on the weighting of the criteria, runs every time and not only on request. It shows where the winner flips, which criterion the decision actually rests on, and whether some option never wins under any plausible weighting. The resulting memo names what was ruled out and why, along with the risks that remain open even in the recommended option.